**Q: My Claude Code plugin eval keeps running into rate limits before it gets through everything. What's the practical way to get a clean result?**

Wait until the limit resets, then run `claude plugin eval` again. Every eval run and every judge grader is a real model call counted against your plan's usage or your API bill, and runs that end on a usage-limit or rate-limit error score 0 without grading.

If you need to stay under the limit on the next attempt, make the invocation smaller in one of two ways. Pass `--runs 1`, or add a `--case` filter so that only the matching cases run:

```bash
claude plugin eval . --runs 1
```